**Resumable Messages takeover of a half-finished turn**

Resumable Messages, a Claude API beta, can let another model take over a turn that was refused after part of it was written, such as a long report stopped halfway. Takeover is possible in some refusals, not all. To request it, the token retry ends `messages` with all the complete blocks of the turn, counting those from the refused response. The response then opens with a `fallback` block. The client adds that response's `content` to the same `assistant` message that holds the earlier blocks.